**Don't all Claude models discard older thinking unless told otherwise?**

*That was my understanding, so I assumed advisor caching breaks by default everywhere.*

Only some do. With thinking on and no explicit `clear_thinking` configuration, the default depends on the model:

- **Keep all turns:** Claude Opus 4.5 and later Opus models, Claude Sonnet 4.6 and later Sonnet models, Claude Haiku 5.5, and Claude Fable and Claude Mythos models.
- **Default to `keep: {type: "thinking_turns", value: 1}`:** earlier Opus and Sonnet models, and Haiku models through Claude Haiku 4.5.

The second default shifts the transcript that the advisor model reads each turn. With the beta advisor tool's `caching` option enabled, that causes advisor-side cache misses, which raise cost without changing the advice. Setting `keep: "all"` prevents them.